A bike-repair wiki passes matching articles to Claude and wants every answer to point back to the passage it came from. While migrating to Claude API version `2026-10-21`, the maintainer deletes every key named `citations` from outgoing requests, including the one that asked for references.

That cleanup is too broad, because two different things share the name. The setting on documents and search results remains valid in `2026-10-21` and should be restored:

```json
"citations": {"enabled": true}
```

The form that returns a 400 error is a non-empty `citations` array on a `text` block in a `user` message. This includes `text` blocks inside `search_result` blocks, so the maintainer removes the arrays there while leaving the setting on the search result itself. Citations on `text` blocks in `assistant` messages, such as Claude's earlier answers sent back, can stay as well.